**I ran Compose for self-hosted Claude Managed Agents and the server just never starts. Where do I look first?**

Start with the `migrate` container's log:

```bash
docker compose logs migrate
```

The Docker Compose stack for self-hosted Claude Managed Agents includes a one-time container named `migrate`, whose job is to create the database tables. The server starts only after `migrate` has exited with status `0`. A `migrate` container that has stopped with that status is therefore normal, since it's meant to run and finish. When it hasn't exited with `0`, the server doesn't start, which is why this log is the place to check. Run the command in the terminal that you keep for `docker compose` commands.